**New to this and a little nervous. My understanding is that Claude can't pay anyone or move funds through SuperBooks. Have I got that right?**

You have. The SuperBooks listing in the Claude marketplace states that the connector "never moves money". Bank connections, payments and billing exist only in the SuperBooks app, so they are not something Claude handles through the connector. One action does reach someone outside your account: sending an invoice emails it to your customer. SuperBooks says nothing else leaves your account. An invoice that Claude drafts is also not sent until you say so.